In the last weeks of term, a third-year student realizes that two of his cases will outlast him and one will end before he leaves. He wants the incoming students to pick up where he stopped.

Claude for Law School Clinics, a plugin from Anthropic's anthropics/claude-for-legal repository, covers both ends of the semester. `/semester-handoff` handles offboarding by producing a handoff memo per case for the next cohort. It doesn't close cases. A case closing at semester end gets a final `/status internal` memo and is marked closed in the handoff document, which is the route for his third case.

The arriving students start with `/ramp`, the semester onboarding command, which covers clinic procedures, a tool walkthrough and practice exercises. It doesn't replace the professor's orientation.